**Does the AccuWeather plugin in Claude work outside my own area? And past weather?**

Both are covered. The AccuWeather® listing in the Claude marketplace states that users can search any location worldwide, so the plugin is not confined to the place where the user happens to be. The same listing says users can explore historical weather data and climate normals, which means the plugin looks backward as well as forward. A traveller weighing a trip abroad, for example, could search for the destination and then look at its historical weather data and climate normals. Worldwide location search, weather history and climate normals are all part of what AccuWeather® describes for its Claude plugin.